An array of members, a true-or-false flag and a token that may be null make up the top level of what the Claude API returns for a group's member list:

```json
{
  "data": [
    {
      "created_at": "2025-03-12T18:22:41.123456Z",
      "email": "jane.doe@example.com",
      "updated_at": "2025-03-14T09:05:17.456789Z",
      "user_id": "user_01WxYzAbCdEfGhJkMnPqRsTu"
    }
  ],
  "has_more": true,
  "next_page": "cGFnZV90b2tlbl9leGFtcGxlXzE3MzQ1Njc4OTA="
}
```

In this 200 response from List Compliance Group Members (`GET /v1/compliance/groups/{group_id}/members`), those three parts are named `data`, `has_more` and `next_page`, in that order.